**Q: Could someone show a complete Gradle build file for a tiny Java program that calls Claude? I keep finding fragments.**

Here is the whole `build.gradle.kts` from the Claude API Java quickstart:

```kotlin
plugins {
    application
}

repositories {
    mavenCentral()
}

java {
    toolchain {
        languageVersion = JavaLanguageVersion.of(25)
    }
}

dependencies {
    implementation("com.anthropic:anthropic-java:3.27.0")
}

application {
    mainClass = "QuickStart"
}
```

It has five blocks. The first applies the `application` plugin, and the second names `mavenCentral()` as the repository. The toolchain is set to Java 25, and the quickstart needs JDK 25 or later. The `implementation` line adds the Anthropic Java SDK at 3.27.0; check Maven Central for the current version. Finally, `mainClass = "QuickStart"` matches the `QuickStart.java` file that you save in the Java source directory, usually `src/main/java/`. Start the program with `gradle run`.